While cleaning up an older Python Claude Agent SDK project, Wei finds a line that limits how many tokens Claude may spend on internal reasoning. The original author wanted to keep token usage down without hurting answer quality too much. Wei needs to decide whether to keep it.

The line sets `max_thinking_tokens`. Version 0.1.6 of the Python SDK added this option to control the maximum number of tokens allocated to Claude's internal reasoning process, allowing developers to balance response quality against token usage.

Version 0.1.36 deprecated it. That release added the `thinking` field to `ClaudeAgentOptions`, with the types `ThinkingConfigAdaptive`, `ThinkingConfigEnabled` and `ThinkingConfigDisabled`, and `thinking` took precedence over `max_thinking_tokens`. On a release from 0.1.6 up to, but not including, 0.1.36, Wei keeps the option. On 0.1.36 or later, Wei moves to `thinking`.